"Authentication failed while accessing the repository" is a message that can stop a Claude Code cloud session on a GitHub Enterprise Server (GHES) repository. It may mean that you have not connected your own GitHub Enterprise account. To fix it, open the repository picker on claude.ai/code, connect the account from there, and then start a new session. GHES, a self-managed GitHub instance, is supported for Team and Enterprise plans.